Cloud Room Connector APIs for Zoom are documented in `references/crc.md`, and neighbouring files handle Clips, Cobrowse SDK, Virtual Agent, Revenue Accelerator, number management, auto dialer and healthcare. Others address workforce management, quality management, Contact Center, commerce and billing, Marketplace app management, Video SDK REST APIs, video management, Whiteboard, Tasks, Scheduler and Events. All of them appear under the heading Additional API Domains in the `build-zoom-rest-api-app` skill, part of the partner-built Zoom plugin in the anthropics/knowledge-work-plugins repository.